An employee handbook uploaded earlier as a PDF can be shown to Claude without sending its bytes again. The user message carries a question as a text block and a second block naming the stored file by ID:

```python
response = client.messages.create(
    model="claude-opus-5-6",
    max_tokens=16000,
    messages=[{
        "role": "user",
        "content": [
            {"type": "text", "text": "What does the handbook say about remote work?"},
            {"type": "document", "source": {"type": "file", "file_id": uploaded.id}},
        ],
    }],
)
```

That second block is the Files API `document` block, written here for the Anthropic Python SDK (0.124.0 or later, no beta header). It omits the two optional fields, `title` and `citations`. Amazon Bedrock and Google Vertex AI don't support this feature.